Mei is reviewing a pull request from a new colleague on a Mac app for remote music lessons. To save a network call, he has placed the Zoom SDK secret in the app that customers download. Mei wants a clear reference for her objection.

She finds it in the Zoom plugin from Anthropic's knowledge-work-plugins repository. The first guardrail of its macOS Meeting SDK Join/Start Pattern example says, "Keep SDK secret off client." The client here is the macOS app itself. Both flows in the example have the app obtain its signature from the backend. An attendee who joins gets a short-lived signature from the backend, and a host who starts a meeting gets a role-aware signature from the backend along with the host's `ZAK` token. Mei asks her colleague to remove the secret from the app and request the signature from their server.